**Q: I don't have a list of our brand colours written down, only our logo. I believe the Beehiiv plugin for Claude can still match my newsletter's look to our brand from that. True?**

A: That is correct. The Beehiiv plugin's `brand-newsletter`, as described in the Claude plugin marketplace, can work from any of three starting points: a site URL, a logo, or colours that you provide. A logo is therefore one of the accepted inputs. From it, `brand-newsletter` sets three things in beehiiv to match the publication's brand colours and style: the post theme, the post template theme and the footer. The look of a beehiiv website is handled by a different item in the plugin, `design-website`.